Sixteen agents are translating files in one shared worktree for Hiro, who leads a port of a mapping engine. His worry is that one agent will try to undo its own mistake and wipe out everyone else's unfinished changes. His reviewer agents still need to see what changed.

The Claude Code Migration Kit's `settings.json` splits git commands into two groups. Mutating commands are denied, because one agent running `git reset` or `git checkout` in a shared worktree destroys the in-flight work of every other agent there. With sixteen agents sharing a worktree, one reset destroys the work of fifteen. Read-only commands (`git status`, `git diff` and `git log`) stay allowed because reviewers use them as evidence.

Hiro gets both behaviors by copying the kit's `templates/settings.json` to `.claude/settings.json` in the repo being migrated.